**Briefing: duplicate and deprecated entries in the Zoom IQ scope list**

**Where the list is.** `classic-scopes.md` is a reference file for the OAuth skill of the Zoom plugin, found under `partner-built/zoom-plugin` in the GitHub repository `anthropics/knowledge-work-plugins`. It names https://developers.zoom.us/docs/integrations/oauth-scopes/ as its origin and sets out Zoom's classic OAuth scopes with the APIs tied to them. Scopes beginning with `iq_conversation`, `iq_deal`, `iq_playlist` and `iq_team` are part of its Zoom IQ group, which contains other scopes as well.

**The pattern.** Under a single Zoom IQ scope, many APIs are listed twice. One entry is the current version, and the other has the same name followed by the marker [Deprecated]. List conversations, List deals, Upload IQ file and Get a user's playlist are all examples. A count of entries under a scope can thus be higher than the count of distinct API names.

**A small case.** `iq_playlist:read` and `iq_playlist:read:admin` share the description "View all playlists information". Each has two entries, which are two versions of one API:

```
Get a user's playlist [Deprecated]
Get a user's playlist
```

**A mixed case.** File uploads for Zoom IQ belong to `iq_conversation:write` and `iq_conversation:write:admin`. Upload IQ file and Upload iq multipart file each appear in a current and a deprecated form under those scopes. The third upload API, Initiate and complete a multipart upload, appears once and carries no marker, so the doubling is common without being universal.